**Zero data retention and the unified Claude experience**

Zero data retention (ZDR) rules out the unified Claude experience. An organization that uses ZDR can't have the experience, which places chat and Claude Cowork in one conversation, enabled. The February 1, 2027 default-on date for organizations with customer-managed encryption keys (CMEK) doesn't change this, because that date doesn't apply to organizations that also use ZDR.